After three rounds with a packaging vendor, a contract negotiator has two small points left: a survival period shorter than her team's standard, and a phrase styled differently from the house template. She must decide whether either is worth another round.

The two lower levels of the severity scale in the `ip-clause-review` skill, part of Anthropic's claude-for-legal `ip-legal` plugin, address this. 🟡 Medium means push in the first round and accept if it's the last open item. The skill's examples are cosmetic but imprecise language and survival periods shorter than standard. 🟢 Low means "Note it, don't spend capital," and applies to a stylistic deviation that doesn't change the IP allocation.

Her survival period fits Medium, so it can be accepted once nothing else remains open. The style difference fits Low, provided it leaves the allocation unchanged. The ratings Claude assigns are a draft for attorney review.